Farida leads a team with four small services that call Model Context Protocol (MCP) servers unattended. Some are in TypeScript and some in Python. The identity team gave two of them an ID with a shared secret and the other two a private key. She needs to tell each developer which class to use.

Under the OAuth Client Credentials extension, which covers machine-to-machine authentication, the official MCP SDKs supply one provider class per credential format in each language. With a client secret, TypeScript code uses `ClientCredentialsProvider` and Python code uses `ClientCredentialsOAuthProvider`. With a JWT private key, TypeScript code uses `PrivateKeyJwtProvider` and Python code uses `PrivateKeyJWTOAuthProvider`. The TypeScript classes come from `@modelcontextprotocol/client`, and the Python ones from `mcp.client.auth.extensions.client_credentials`. Where Farida has a choice, JWT assertions are the recommended format: they are short-lived and the signing key is never transmitted, whereas client secrets are long-lived.